Sixty days forward from the document's creation date, written `[dateCreated, dateCreated + 60 days]`, is the default window for locating the payment of an ERP invoice or bill when the user cannot give a date. It starts at the creation date because the `tres-invoice-bill-matching` skill of the TRES Finance plugin for Claude Code assumes payment comes on or after that date, usually within days, and not before. Before using the default in its fallback search, the skill has Claude ask for an approximate payment date and mention that a transaction hash is the fastest route.